Tomasz, a bioinformatician, has cell-by-cell sequencing runs from several batches. He needs to merge them and label the cell types, see how the interesting genes interact, and find public experiments to compare against. So far he has stitched this together with separate scripts.

Three Claude Science plugins in the **Claude Science: Life sciences** set line up with those steps. The Single cell plugin combines and annotates cells with scvi-tools, and it covers CZ CELLxGENE CellGuide and GTEx Portal. The Pathways plugin covers Complex Portal, IntAct, Reactome, and STRING. The Omics datasets plugin covers ArrayExpress, GEO, MetaboLights, MGnify, and PRIDE.

Merging and labeling is work for Single cell, the interaction question belongs to Pathways, and the search for comparison data in GEO or ArrayExpress belongs to Omics datasets.